**What to do at page teardown with Zoom Virtual Agent**

During page teardown, a web page that uses Zoom Virtual Agent removes its event listeners. Those listeners were registered earlier, after the wait for readiness and before the control calls. This cleanup closes out the six-step web lifecycle that the Zoom plugin's virtual-agent skill documents. The Zoom plugin is the partner-built Claude plugin for planning, building and debugging Zoom integrations.